**Leaving token room for thinking plus the reply**

Thinking and the visible answer draw on one shared limit when `claude-haiku-5-5` responds. That model thinks adaptively unless instructed otherwise, and `max_tokens` covers both the thinking and the reply. A limit sized only for the answer would not account for the thinking. The TypeScript tutorial for building a Model Context Protocol (MCP) client allows 10000 tokens for this, stored in `MAX_TOKENS` next to the model ID:

```typescript
const ANTHROPIC_MODEL = "claude-haiku-5-5";
// The model thinks adaptively unless told otherwise, and max_tokens caps thinking
// plus the reply, so leave room for both.
const MAX_TOKENS = 10000;
```